`limited` and `unrestricted` are networking modes for cloud environments, the sandbox configurations in Claude Managed Agents (beta). `limited` pairs with an explicit list of hosts in `allowed_hosts` and reduces the risks of open internet access. `unrestricted` lets sandbox code reach any internet host except those on a general safety blocklist. The deciding factor is whether the agent's destinations can be written down beforehand. If they can, `limited` is the mode to pick. `unrestricted` is meant only for an agent that must reach sites that cannot be listed in advance.